**Q: If I use Contact Manager for GoHighLevel and later add another MakeBox plugin for GoHighLevel, my understanding is that one plan covers both. Correct?**

Yes, according to the Contact Manager for GoHighLevel listing in the Claude marketplace. It states: "One MakeBox plan covers all the tools and all MakeBox plugins for GoHighLevel." That covers two things. The first is the full set of MakeBox tools for GoHighLevel, which MakeBox AI, the plugin's maker, counts at more than 700 actions. The second is every MakeBox plugin for GoHighLevel, so Contact Manager and another MakeBox plugin for GoHighLevel fall under the same plan. The statement is about MakeBox's GoHighLevel tools and plugins specifically.